The sample works, and Lucía, who leads a two-person team making an events product, has to decide what to build after it. The Hello World Zoom App quick start in the Zoom plugin for Claude closes with three suggestions. The first is adding In-Client OAuth (`in-client-oauth.md`) for seamless re-authorization. The second is adding the Layers API (`layers-immersive.md`) for immersive experiences. The third is reviewing the security headers for Marketplace approval.

For that last item, the sample's `server.js` already sets OWASP security headers, which it marks as required for Marketplace approval:

```javascript
app.use((req, res, next) => {
  res.setHeader('Strict-Transport-Security', 'max-age=31536000');
  res.setHeader('X-Content-Type-Options', 'nosniff');
  res.setHeader('Content-Security-Policy', "frame-ancestors 'self' zoom.us *.zoom.us");
  res.setHeader('Referrer-Policy', 'same-origin');
  next();
});
```

Lucía can start her review from these four headers.